**Worked example: adding up stored bytes in the Claude Files API with TypeScript**

An organization may keep 1 TB in total in the Claude Files API, the part of the Claude API that stores uploads so that Messages API requests can refer to them by `file_id`. A team that uploads many reports wants to know how much space its files take. The TypeScript SDK (`@anthropic-ai/sdk`) can answer that with one loop:

```typescript
import Anthropic from "@anthropic-ai/sdk";

const client = new Anthropic();

let total = 0;
for await (const f of client.files.list()) {
  console.log(`${f.id}: ${f.filename} (${f.size_bytes} bytes)`);
  total += f.size_bytes;
}
console.log(`Total: ${total} bytes`);
```

The loop uses `for await` directly on `client.files.list()`, and each pass hands over one file object. Three of its fields appear here. `id` is the file ID, `filename` is the file's name, and `size_bytes` is the size counted in bytes, which is the value that the script accumulates.

No beta header appears anywhere in the script. The Files API has left beta, so the call goes through `client.files`, provided that the installed SDK is version 0.119.0 or later.

Running the tally costs nothing, because listing is a free file operation, like uploading and deleting. Charges arise when a file's content is used in a message, where it is billed as input tokens. The script has no counterpart on Amazon Bedrock or Google Vertex AI, since the Files API isn't available on either platform.